**Shape of a tool definition in the Claude Messages API**

A tool definition is an object with three keys: `name`, `description` and `input_schema`. The schema has `"type": "object"`, a `properties` map in which each entry has its own `type` and `description`, and a `required` list of property names. A Python example:

```python
web_search_tool = {
    "name": "web_search",
    "description": "A tool to retrieve up to date information on a given topic by searching the web",
    "input_schema": {
        "type": "object",
        "properties": {
            "topic": {"type": "string", "description": "The topic to search the web for"},
        },
        "required": ["topic"],
    },
}
```

One or more such definitions go into the request's `tools` parameter as a list, such as `tools=[web_search_tool]`.